**At what point exactly does a Managed Agents session re-attempt a failed MCP login? I figured one failure meant the server was dead for the whole session.**

One failure isn't final. When a Claude Managed Agents session can't authenticate to a declared MCP (Model Context Protocol) server because its vault credential is invalid, it reports the problem in a `session.error` event and retries authentication later. The trigger is a status change: the next transition from `session.status_idle` to `session.status_running`.

One limit matters when you plan a fix. A vault, the store that holds the credential, is attached with `vault_ids`, and that field can be set only when the session is created, so you can't attach a different vault to the existing session.